**Q: Why would an Owner need to look over my config before I deploy? I'm the engineer on our Claude Enterprise MCP tunnel, and I copied the values from their message.**

The tunnel stack's setup component has no way to detect a wrong tunnel domain, so a copying slip won't be caught for you. A person has to compare the values. Ask an Owner (Owner or Primary Owner) to open the tunnel's page in claude.ai and check two items against your file: the tunnel ID, which starts with `tnl_`, and the domain, which looks like `abc123.tunnel.anthropic.com`. On a Helm install, the file to compare is `values.yaml`. With Docker Compose, the values are in `.env`.